**Timeline: four of Anthropic's 2026 articles on Claude Code**

Between June and December 2026, Anthropic published several articles on how engineering work changes with Claude Code. Four of them, in date order, cover team organization, agentic loops, code migration and business value.

**June 3, 2026: "Running an AI-native engineering org."** This article covered a talk given at Code w/ Claude SF 2026 by Fiona Fung, Director of Engineering for Claude Code and Claude Cowork. Fung walked through how the team's processes and structure changed once agentic coding, meaning coding done with AI agents, became the default way of working.

**June 30, 2026: "Loop engineering: Getting started with loops."** Anthropic set out how the Claude Code team defines agentic loops. The article gave practical guidance on a progression that starts with turn-based loops and continues to goal-based, time-based and proactive loops, along with when to use each.

**July 16, 2026: "How Anthropic runs large-scale code migrations with Claude Code."** Written as a step-by-step guide, it deals with running large code migrations with AI agents. It includes Bun's million-line port from the Zig language to Rust.

**December 3, 2026: "Understanding the business value of Claude Code."** Here Anthropic shared findings from an IDC study of four enterprises. The study, which Anthropic sponsored, looked at how those enterprises use Claude Code across the software development life cycle and what value they have realized.

The two June articles draw on the Claude Code team's own practice, while the December one reports on four enterprises.